Building chunking, search and retrieval takes technical effort, and not every Claude application earns that effort back. Some do well by placing the whole document in a single prompt, and others only become workable and fast enough once relevant pieces are selected per question. Weighing that overhead against the needs of the specific application is how a developer decides whether to adopt Retrieval Augmented Generation (RAG).